A Keycloak realm that accepts workload authorization grants from self-hosted Claude Managed Agents must serve only one deployment's agents and one MCP server with one tenant. This narrow realm replaces the `resource` check, which Keycloak does not perform on grants. A second MCP server or a second deployment gets a realm of its own. If a realm is shared, one MCP server can obtain a token that another server accepts.